**Q: Since Claude Code's sec-default mod protects our added tools at `tool.list`, users' plugins can't get ahead of calls to them either, I take it?**

They can. The guard holds on the listing alone: a person's `tool.call` hook still runs above an organization's on a tool the organization added.

On the listing, sec-default's `tool.list` hook matches by name and reads no tool's schema. It catches its own errors, so whatever fails after it has the organization's listing, that listing stands. It refuses only when that listing is unread, and the engine then keeps the answer that stood.